An engineer at a travel startup wants Claude to look up current events near a traveler, run no more than three searches per request, and favor results relevant to Lisbon.

The web search tool in the Claude Messages API fits. It can be declared in `tools` with type `web_search_20260209` or `web_search_20260318`, and the name is `web_search` in both cases. Both versions take the same optional fields: `allowed_callers`, `allowed_domains`, `blocked_domains`, `cache_control`, `defer_loading`, `max_uses`, `strict` and `user_location`. Either one therefore handles her needs:

```json
{
  "type": "web_search_20260209",
  "name": "web_search",
  "max_uses": 3,
  "user_location": {"type": "approximate", "city": "Lisbon", "country": "PT"}
}
```

One field separates these two versions. `response_inclusion`, which controls how result blocks consumed by a completed `code_execution` call appear in the response, is available on `web_search_20260318` and not on `web_search_20260209`.